The "Claude Code: Foundations" webinar from Anthropic teaches how to show Claude Code how a codebase works, using three groups of tools. The claude.md file serves as the project briefing. The `/init` and `/clear` commands manage context. Skills, plugins and sub-agents encode a team's standards and best practices so that Claude Code works by them.